**The `Autocomplete` context in Claude Code keybindings**

`Autocomplete` is the Claude Code keybinding context that applies while the autocomplete menu is open. A context is the part of the interface where a block of bindings in `~/.claude/keybindings.json` takes effect. This one offers four actions. `autocomplete:accept`, on Tab by default, accepts a suggestion. `autocomplete:dismiss`, on Escape, dismisses the menu. `autocomplete:previous` is bound to Up and goes to the previous suggestion, while `autocomplete:next` is bound to Down and goes to the next one.